**Q: After I marked a test run as `"running"` on the Claude Messages API, Claude told the user something and ended its turn with no tool call. My loop treats that as "task finished." Is the job abandoned?**

It isn't, and your loop should allow for this case. With async tools, where a `tool_result` with `status: "running"` is followed later by the real outcome, Claude may have something to tell the user, say it, and call no tool, not even `wait`. Ending the turn that way is normal and doesn't end the work. Keep the test run going and keep track of the open call. When the tests finish, send their `tool_result` for the original call in a new `user` message.